**We rolled out a new `managedMcpServers` list, and on older Claude Desktop installs the project `.mcp.json` servers vanished from Code sessions. Why?**

Check whether every entry in the list has `transport` set to `policy-only`. That value, added in Claude Desktop v2.110.0 (2026-09-15), makes an entry set `toolPolicy` for a plugin-provided MCP server without connecting to or launching anything. Releases earlier than v2.110.0 cannot read `managedMcpServers` at all when the list contains only `policy-only` entries. Until those devices update, they leave MCP servers that users added themselves, or that a project's `.mcp.json` declares, out of Code sessions. Don't deploy a list made only of `policy-only` entries until every device has updated.